Output looks low one morning, and a production scheduler suspects that a shift's numbers are missing from the day. Her plant has also never recorded its details in a profile, so she is unsure which clock the times follow.

The freshness line on the short Operations page covers both doubts. This page comes from the morning-plant-pulse skill in the Claude for Manufacturing plugin, and the line sits just below Safety. It is one line, not a table, unless sources disagree.

When the day holds fewer shifts than most days, the line says "Not a complete plant day: …" and gives the shifts that are in. When there is no plant profile, it ends "Times are plant local, assumed <zone>; no plant profile." The scheduler reads it before comparing the day's output with other days.